**HTTP status of Validate External Key**

Validate External Key, the beta Claude API operation that tests an external key config against the customer's KMS (key management service), returns HTTP 200 for both outcomes of the test. The 200 means that the operation completed. Whether the key works is reported separately, in the `status` field of the response.

```
POST /v1/organizations/external_keys/{external_key_id}/validate

status: "failure" or "success"
```